The Zoom Plugin for Claude, a partner-built plugin in Anthropic's knowledge-work-plugins repository, works in two modes. In standalone mode, Claude uses the Zoom skills and reference material included with the plugin. In supercharged mode, Claude can also use the bundled Zoom MCP servers, which are defined in the plugin's `.mcp.json` file, for live tool access.